While inspecting HTTP traffic for a podcast show-notes generator, a Go developer notices that a Claude API response contains a property that the SDK's struct doesn't declare. He wants that value now and is considering dropping the SDK for a hand-written HTTP call.

He can stay on the Anthropic Go SDK. Its response structs have a `JSON` metadata field, and inside it is `ExtraFields`, a map of type `map[string]respjson.Field`. The map holds any properties from the JSON response that the struct doesn't specify, which makes it useful for API features not yet present in the SDK.

He looks the property up by its JSON key and calls `.Raw()` to get the raw JSON value. In this snippet, `res` is the response struct and the key is a placeholder:

```go
body := res.JSON.ExtraFields["my_unexpected_field"].Raw()
```